**Anthropic's principle of non-disruptive crawling**

Anthropic's web crawling follows the principle that it should not be intrusive or disruptive. The company aims for minimal disruption in two ways. It is thoughtful about how quickly it crawls the same domains, and it respects Crawl-delay where appropriate. Crawl-delay is a non-standard extension to a site's robots.txt file that Anthropic supports for limiting crawling activity. Anthropic accesses web content through three robots: ClaudeBot, Claude-User and Claude-SearchBot.